**Q: Stack's up. Quick way to see if my MCP tunnel connected? Claude Enterprise, Docker Compose.**

Search the tunnel client's log from the deployment directory:

```bash
docker compose logs tunnel-client | grep -E "relay authenticated|at capacity"
```

A healthy result has two properties. First, you see `relay authenticated` lines, which mean Anthropic accepted the connect token, and those lines list your route names. Routes are the names that you gave your MCP servers in the tunnel configs, such as `docs` and `search`. Second, no `at capacity` line appears.

If your output is different, look up your case in the procedure for checking an MCP tunnel. This check covers the connection, while the domain and certificate need a test tool call.